# Worked example: deciding what to write down after a week with Claude Code

Priya notices that she repeats herself. The cause is that each Claude Code session starts from a fresh context window, and knowledge crosses sessions through CLAUDE.md files, which she writes, and auto memory, which Claude writes from her corrections and preferences. She sorts four items from the week.

**The test command.** On Monday and again on Tuesday she typed that tests run with `npm test`. Typing the same correction as last session is a signal to add to CLAUDE.md, the place for anything she would otherwise re-explain. The other signals are Claude repeating a mistake, a code review catching something Claude should have known about the codebase, and context that a new teammate would need. A test command matters in every session, so it goes in.

**A convention for database query files.** This concerns one part of the codebase only. She makes it a path-scoped rule, using a topic-specific file in `.claude/rules/`, where instructions can be limited to file types or subdirectories.

**The eight-step deployment routine.** A multi-step procedure isn't a fact for every session, so she moves it to a skill. CLAUDE.md stays limited to build commands, conventions, project layout and "always do X" rules.

**Her preference for brief summaries.** She leaves this one to auto memory, which is turned on in her sessions. It records preferences, corrections and project context that Claude can't derive from the code, with no manual effort from her. It is kept per repository and shared across worktrees, so her second worktree of the same repository uses the same notes. Subagents can also keep auto memory of their own.